"Who decided that?" is the command a wind-farm operator wants in its maintenance portal: pick a Slack channel and a Claude setting, and see which level supplied the value. The prototype compares values across levels, and it is stumped whenever two levels match.

No comparison is needed with the Claude Tag API, which is in beta for Claude Enterprise organizations only. Each channel or workspace object always holds `sources` (`Sources` in C# and Go). For every setting except instructions, its content depends on the kind of read:

* **What applies** (`include_inherited=true`): the level that sets the value, or `{"type": "default"}` when no level does.
* **Stored values** (the default read): the channel or workspace itself, or `null` when the setting is unset there.

The portal's question calls for the first kind. Instructions need separate handling, since their source is a list of contributing levels.